**How are scopes written for Claude Desktop's bootstrap sign-in?**

*I'm used to passing scopes as an array. Same thing in `bootstrapOidc`? And does the choice of scopes matter to my bootstrap server?*

It is not an array. In the `bootstrapOidc` object, `scopes` is a single string with the scopes separated by spaces:

```json
{"clientId":"YOUR_CLIENT_ID","issuer":"https://idp.example.com","scopes":"SCOPE_ONE SCOPE_TWO"}
```

Your server does matter here. Claude Desktop sends the token from the user's browser sign-in as Bearer to the bootstrap server, and that token's audience must match what the server validates. Don't leave `scopes` empty either: if the identity provider shows `AADSTS900144` (Entra) or `invalid_request: scope`, the likely cause is an empty `bootstrapOidc.scopes`, which is required.